**Q: I thought the Claude Enterprise per-user cost numbers were live, so I poll every minute. They barely move. How fresh is this data?**

The report is not live. The data behind the legacy per-user cost report (`GET /v1/organizations/analytics/user_cost_report`) is typically refreshed every 4 hours, so most of your minute-by-minute polls are served from the same export. Four hours is the typical interval, so read the response's `data_refreshed_at` field to see the timestamp of the export you actually received. Anything after that timestamp is incomplete. A refresh can also expire a `next_page` pagination cursor, which then returns HTTP 410.